# Worked example: reading a ReAct trace over 10-K query engines

This example reads output recorded in the Claude Cookbook's LlamaIndex ReAct agent tutorial (Python, published March 2, 2024), whose code sets Claude Opus 5.5 (`claude-opus-5-5`) as the LLM. The agent holds two `QueryEngineTool` objects, each wrapping a retrieval engine over one company's 2021 10-K filing: `lyft_10k` and `uber_10k`. It is created with `ReActAgent.from_tools(query_engine_tools, llm=llm, verbose=True)`, where `query_engine_tools` is the list of those two tools.

The user asks, "What was Lyft's revenue growth in 2021?" The trace begins:

```
Thought: I need to use a tool to help me answer the question.
Action: lyft_10k
Action Input: {'input': "What was Lyft's revenue growth in 2021?"}
```

**The labels.** The `verbose=True` setting produces this printout. Thought is the reasoning, Action is the chosen tool's name, Action Input is what the tool receives, and the Observation that follows is the tool's reply. Every trace in the tutorial finishes with one more Thought and an Answer.

**The choice of tool.** Both tools were available, and the agent selected `lyft_10k` on its own. It made one call, received an observation reporting an increase of $843.6 million, or 36%, and decided that it could answer without further tools. `uber_10k` was never used.

**The argument.** Only one key appears in the Action Input: `input`, whose value is a question in plain text.

**A contrast.** Here the tool received the user's wording unchanged. When the same agent was asked to compare Uber's and Lyft's revenue growth, it did not forward the request verbatim. It wrote a separate question for each company's engine, asking for revenue growth "in dollars and percentage in 2021 compared to 2020".